League, a company that builds digital health experiences for regulated organizations, adopted AI cautiously before its company-wide Claude rollout. Every new tool had to clear a high compliance bar before touching real work, and security reviews backed up about three weeks, according to Anthropic's case study on League. Signy Roland, League's AVP of AI Transformation, said the AI assistants employees had at that time created "tiny little pockets of efficiency" for people in their day-to-day work but were not transformational.